The maintainer of a Go campsite-review summarizer never puts a secret in code, and before upgrading she wants to know whether a different login might get picked up afterward.

```go
client := anthropic.NewClient()
```

The search order is unchanged. With no credential option, Go SDK v2 checks the same places as v1 and uses the first that is set. It starts with `ANTHROPIC_API_KEY`, then `ANTHROPIC_AUTH_TOKEN`, then `ANTHROPIC_PROFILE`. After those come the workload identity federation variables, and the active profile on disk is last.

One case deserves a look. A v1 client with both a key and a token sent both, while a v2 client holds one credential. If the first two variables are both set, the key is used and the SDK logs a warning once.